On a platform team, an architect has built a homemade layer that sits in the middle of Model Context Protocol (MCP) traffic, checks what passes through, and rewrites some of it. She would like a common approach and asks whether anyone in the MCP project is standardizing one.

The MCP Interceptors working group is doing so. Its focus is standardizing how context operations are intercepted, validated, and transformed. Five people lead it: Sambhav Kothari, Peder Holdgaard Pedersen, Kurt Degiorgio, Uk-Jae Jeong, and Ola Hungerford. The Interceptors working group has no Discord channel listed yet, so she has the leads' names but no channel name to search for. How to join a group is explained on the MCP community page "Working groups and interest groups".